**Q: Zoom Meeting SDK for Web: what object do I call in each view, and how does each one behave on the page?**

Client View works through `ZoomMtg`, a global singleton. Its methods use callbacks, and the meeting takes over the full page. Component View works through an instance that you create with `ZoomMtgEmbedded.createClient()`. Its methods return Promises, and the meeting can be embedded in any container. The zoom-meeting-sdk-web skill in the partner-built Zoom plugin for Claude lays out this contrast, and the shape of the calls shows it:

```javascript
// Client View: global singleton, callbacks
ZoomMtg.getCurrentUser({
  success: (res) => console.log('Current user:', res.result.currentUser)
});

// Component View: instance, Promises
const client = ZoomMtgEmbedded.createClient();
await client.init({ zoomAppRoot: document.getElementById('meetingSDKElement') });
```